Omar renamed a prompted value in his Claude Code plugin from `token` to `api_token`, but the plugin's MCP (Model Context Protocol) server entry still says `${user_config.token}`. He has no routine for catching leftovers like this before teammates do.

Running the validator on Claude Code v2.1.281 or later catches it:

```bash
claude plugin validate ./my-plugin
```

From that version, the command checks the MCP server entries a plugin declares, and the errors it raises include three cases. One is an entry that Claude Code would drop when it loads the plugin. Another is a `${user_config.KEY}` reference to an option that the manifest, `plugin.json`, doesn't declare under `userConfig`, which is Omar's mistake. The third is a remote `url` that isn't a valid absolute URL.

Changing the reference to `${user_config.api_token}` makes it match the declared option.